Certificate Maker, a plugin for Claude that turns a list of names into printable certificates, is meant for groups. Its marketplace listing names four: a sports club, a class, a course, or a team at work. In each case the plugin makes one finished page per person in a single design.